**Async calls begin with their first result**

An async call on the Claude API is a custom tool call whose first result is a `tool_result` with `"status": "running"`, known as a running result. The tool's definition has no field for this.

```json
{
  "type": "tool_result",
  "tool_use_id": "toolu_01",
  "content": "Started job 12. The tests are still running.",
  "status": "running"
}
```

Only calls to custom tools qualify, and the model must support async tools. If Claude's response made other calls, their answers go in the same message as this block, as usual.